Every few weeks, an engineering manager whose team runs Model Context Protocol (MCP) servers scrolls back through chat history to work out which security matters moved forward. He copies fragments into a spreadsheet and still misses things.

The MCP Security Interest Group produces a monthly digest that covers this ground. The digest summarizes three things: routed items, meaning topics that the group handed to the group that owns them; open topics; and advisories. It is a summary, with no meeting duration attached, and it runs on the same monthly rhythm as the group's 45-minute forum call. Reading it once a month tells the manager what was handed on, what remains under discussion and which advisories came up. For discussion between calls, the group uses the `#security-ig` channel on the MCP Contributors Discord.